**Prompt wording is not keeping searches on topic**

A marathon-training app runs its agent's sandboxes on its own infrastructure and wants answers drawn from a few running publications. So far the developer has relied on a prompt line asking the agent to stick to those sites.

Claude Managed Agents (beta) has a setting for this on the tools themselves. Self-hosted environments do not limit the `web_search` and `web_fetch` tools, and neither does `unrestricted` networking in a cloud environment, so the environment offers no restriction of its own in these cases. The control is on the tool's entry in the agent toolset, where `allowed_domains` or `blocked_domains` can be set. For a short list of trusted publications, `allowed_domains` is the match; `blocked_domains` suits excluding particular sites.

A cloud environment with `limited` networking already applies `allowed_hosts` to both tools, and the same domain settings restrict them further.